A process engineer tested her choice of welding method under many different priorities, and the same method won each time. With nothing dramatic to show, she thinks of cutting that part from the memo to save the approver's time.

The trade-study-report skill in the Claude for Manufacturing plugin says to keep it. A sensitivity analysis varies a trade study's criterion weights to test the ranking, and one that comes back "stable across the whole plausible range, no flip found" is not a wasted step. The skill holds that it belongs in the memo with the same weight as a finding that the decision is fragile. In its words, "The absence of sensitivity is itself the finding." The stable result is the evidence that makes the recommendation strong, and it lets a reviewer sign off without re-running the numbers themselves.